Saying "draft minutes" or "written consent" is one way to bring up a minutes-drafting workflow in Anthropic's claude-for-legal repository, and so is saying "board minutes", "committee minutes" or "upcoming board meeting". A typed phrase is not the only route, since an upcoming board or committee event detected on the calendar also counts as a trigger. All of these lead to the board-minutes skill of the corporate-legal plugin.